**Q: We have about 150 workspaces and keep adding more. How do I tell the Anthropic Terraform provider which ones should export spans to our telemetry destination?**

Use the required `workspaces` argument of `anthropic_beta_telemetry_destination`, which takes `all`, `include` or `exclude`. With `all`, the destination covers every current and future workspace in the organization. With `exclude`, it does the same but skips the workspaces you list. On Claude Platform on AWS, both `all` and `exclude` apply to every Region.

A configuration can list at most 100 workspaces, so an `include` list cannot name all 150 of yours. To cover more than 100, use `all`, or use `exclude` with the workspaces to leave out:

```terraform
workspaces = { all = {} }
```

Either choice also picks up the workspaces you create later.